**Telling Claude where an MCP handle comes from**

Claude has to learn that the `event_id` required by `add_room` is the one produced by `create_event`. In a Python MCP (Model Context Protocol) server, a developer states this in a short text for each tool. One reads "Start planning an event. Returns an event_id." and the other names the tool that supplies the ID:

```python
events = {}

@mcp.tool()
def add_room(event_id: str, room_id: int) -> str:
    """Book a room for an event. Needs the event_id from create_event."""
    events[event_id]["rooms"].append(room_id)
    return f"Booked room {room_id}."
```

That triple-quoted text in an `@mcp.tool()` function is the tool's description, and `event_id` is a handle, the ID that finds a saved record.